**Am I right that the Growthbook plugin for Claude has tools for both pulling up experiments and starting new ones?**

Yes. The GrowthBook MCP Server, which is what the Growthbook plugin in the Claude marketplace provides, includes `get_experiments` and `create_experiment`. Two more tools relate to the data around experiments: `get_metrics` and `get_attributes`. GrowthBook itself is an open source feature flagging and experimentation platform, and the server is meant to let AI assistants set up A/B tests and analyze experiment results there. The plugin's sample requests show both directions. "Summarize my last 20 experiments" looks back at existing work, and the request for an A/B test comparing two checkout button colors makes a new one.